A team behind a freight-quoting tool runs a cleanup script that removes cloud resources which look unused. One candidate is the Azure Key Vault key attached to their Claude Platform workspace, and someone assumes any mistake could be fixed afterward.

That key is a customer-managed key (CMEK), which Anthropic uses to encrypt the workspace's data while the customer holds it. It is available through Enterprise Frontier Safeguards (beta), among other routes. Deleting it is irreversible. Revoking or disabling behaves differently: Anthropic loses the ability to decrypt what the key protects, but only until you re-enable the key or restore Anthropic's access to it.

The team should exclude the key from the script's deletions. If they want to cut off Anthropic's decryption and keep a way back, disabling or revoking is the action to take, with requests to the workspace failing after up to an hour.